**Reviewer's checklist for merger-model skill deliverables**

Use this list to check work produced by the merger-model skill, which belongs to the investment-banking plugin in Anthropic's repository anthropics/financial-services and analyzes whether an acquisition increases (accretion) or decreases (dilution) earnings per share, or EPS.

**Deliverables**
- The Excel workbook contains six parts: an assumptions tab, sources and uses, a pro forma income statement, an accretion/dilution summary, sensitivity tables and a breakeven analysis.
- A separate one-page merger consequences summary exists for the pitch book.

**Sensitivity tables**
- The first table shows accretion/dilution with synergies of $0M, $25M, $50M, $75M and $100M across the columns and offer premiums of 15%, 20%, 25% and 30% down the rows.
- The second table shows accretion/dilution for Year 1 and Year 2 under five payment mixes: 100% cash, 75/25, 50/50, 25/75 and 100% stock.

**Earnings presentation**
- GAAP EPS and adjusted (cash) EPS both appear wherever relevant.
- Purchase price allocation is included. The skill requires it because goodwill and the amortization of intangibles affect GAAP EPS.

**Financing and tax**
- Interest income given up on the cash used has been counted, an item the skill specifically warns against forgetting.
- Interest expense on the newly raised debt has been counted too.
- Synergies and interest adjustments are taxed at a rate that matches the acquirer's marginal rate.